**I swapped my thinking-off setting for `adaptive` and Claude Sonnet 5.6 accepts the call. Am I done?**

That's one of four changes for Messages API code that ran without thinking. The full list:

1. Send `thinking: {"type": "adaptive"}`, or omit the field.
2. Begin at `low` effort.
3. Raise `max_tokens`, since thinking uses output tokens.
4. Handle thinking blocks in responses.

A Python request that had `max_tokens=4096`, thinking off and `high` effort ends up like this:

```python
client.messages.create(
    model="claude-sonnet-5-6",
    max_tokens=20000,
    thinking={"type": "adaptive"},
    output_config={"effort": "low"},
    messages=[{"role": "user", "content": "..."}],
)
```

The fourth step doesn't appear in the request, so review your response parsing separately.